To help people take action toward improving their credit, one Claude marketplace plugin lets them see their rating on each factor behind their credit score, with credit age and credit mix among the factors covered. The plugin making this offer, in the words of its own listing ("see how you're rated on each"), is Intuit Credit Karma.